**Q: We route traffic across Opus, Sonnet and Haiku, some of it still on 4.x versions. Will moving between tiers cost us multi-tool responses?**

All three families have models that support parallel tool use, the Claude API behavior in which one response may contain several tool calls. Check your routing table against these IDs:

- Opus: `claude-opus-5-6`, `claude-opus-5-5`, `claude-opus-5`, `claude-opus-4-8`, `claude-opus-4-7`, `claude-opus-4-6`, `claude-opus-4-5-20251101`
- Sonnet: `claude-sonnet-5-6`, `claude-sonnet-5-5`, `claude-sonnet-5`, `claude-sonnet-4-6`
- Haiku: `claude-haiku-5-5`, `claude-haiku-4-5-20251001`

Two of these IDs carry a date suffix, `claude-opus-4-5-20251101` and `claude-haiku-4-5-20251001`, so copy them in full. With any model in the list, your handler should expect several `tool_use` blocks in one assistant turn and return a `tool_result` for each.